**Am I on a Standard or Premium seat? I've clicked all over Claude and can't find it. I'm a regular member on my company's plan.**

You can't see it from your account. On Claude Team and Enterprise plans, seat types are visible only to Admins and above, so anyone without an Admin, Owner, or Primary Owner role has no way to view their own seat type in Claude.

Ask an Owner or Admin in your organization to check for you. They'll find the answer in Organization settings > Members, where the Tier column shows each member's seat type, such as Standard or Premium.